A platform engineer automates much of her company's administration with scripts. Finance asks her to write a monthly job that adjusts each department's shared Claude allowance, and she looks for an Admin API call to do it.

The shared allowance is a pooled group budget, a beta feature of Claude Enterprise plans that gives a group one monthly amount for all members to draw from. As a beta limitation, pooled budgets aren't available through the Admin API. They can only be managed in Organization settings, so her script can't make this change.

The adjustment is done by hand instead. A Primary Owner, an Owner, or a custom role with the Billing permission set to "Can manage" opens Organization settings > Usage, selects the "By group/tier" tab under Spend limits, chooses "Edit limits" in the group's row menu, and enters the new amount.